Connector text kept in a file is one of the omissions in Claude Compliance API local session transcripts, which Claude Enterprise organizations retrieve for sessions that run on users' machines. That text is not returned with the connector call. The call's `input` shows only a reference to the file, and a saved result shows only the file's path and a short preview.